Effort settings, cost figures and latency numbers gathered on Claude Mythos 5 describe the old model, and prompts carried over were written for earlier models too. After switching, review those system prompts, skills and other instructions, repeat the effort sweep across effort levels, and record new cost and latency baselines. These steps close out the migration checklist for Claude Mythos 5.2.